Owner access (beta) on a Claude Enterprise custom role grants all the admin permissions of an Owner, but only to users whose role is "Custom" and who are in a group assigned to that role. When roles come from directory sync with group mappings, the sync owns each member's role. In that setup, map the user's identity provider group to "Custom" rather than Owner so the custom role applies to them.